**What `closed` mode doesn't seal**

`egress.mode: closed` removes DNS and internet access from a self-hosted Claude Managed Agents sandbox on Kubernetes, yet data can still get out. The sandbox keeps its route to your server, so code carrying its own key or token for that server can store data there. Three tasks belong before any real agent work: confirm that pings are blocked, keep sandboxes away from cluster DNS, and read the mode's other limits in the documentation shipped in your release archive.